A team building a grant-application assistant has Claude extract a funder's requirements, match them to a nonprofit's programs, and write the proposal in a single request. When a proposal comes out wrong, nobody can tell which stage failed.

Prompt chaining on the Claude API fits this problem. It means breaking a task into sequential API calls. Here that would be one call for extraction, one for matching, and one for writing, so the team can read each stage's result.

Chaining isn't needed for every multistep job. With adaptive thinking and subagent orchestration (Claude delegating work to specialized subagents), current Claude models, such as Claude 4.6 and later, handle most multistep reasoning internally. Explicit chaining stays useful when you need to inspect intermediate outputs, as this team does, or when you need to enforce a specific pipeline structure.